Search performance reports on queries, pages, clicks, impressions, CTR and position are one use for a component of the Google Search Console by Markifact plugin in the Claude marketplace. AI search results, URL indexing checks and sitemap management are its other listed uses. The component reaches Google Search Console by going through Markifact, and its name is `google-search-console`.